**Q: Where in the Helm values does the tunnel client get its forward proxy address? `doctor` shows our Claude Enterprise MCP tunnel isn't using the proxy.**

It goes under `tunnel.client.extraEnv`. When a `relay.anthropic.com` hostname in the tunnel client's `doctor` output has no `path` line that names the forward proxy, work through these steps:

1. Set the forward proxy's address for the tunnel client.
2. Remove any `NO_PROXY` entry that matches the hostname.
3. Apply the change to the stack.
4. Run `doctor` again.

Editing `values.yaml` isn't the end of it, because the change has to be applied before the rerun. On Helm, also wait until the rollout ends and no old pod remains, then run the command on each pod. Both relay hostnames must name the proxy for the check to pass.